**What JWT authentication needs in the Zoom scribe skill**

Generating a JSON Web Token (JWT) for the scribe skill takes two Build-platform values: an issuer key to fill the `iss` claim and a secret to sign the token with `HS256`. The environment-variable reference for scribe, part of the partner-built Zoom plugin in the anthropics/knowledge-work-plugins repository, gives each value its own variable and lists both as required. The issuer key belongs in `ZOOM_API_KEY`, and the signing secret belongs in `ZOOM_API_SECRET`.